**Small steps first for newcomers to AI**

Checking the quality of one step takes less effort than checking a long, complex workflow. That is one reason for a beginner to give an AI narrow, clearly defined pieces of work at first, and to save bigger goals for later, once their own skill has grown. Claude Academy's beta course AI Fluency for Scientists gives this guidance in the lesson named "Break a workflow down into steps."